Nadia wants an overnight script to run her project's tests and repair whatever breaks. Nobody will be awake to approve each command or file change.

Claude Code's `--allowedTools` flag fits. In a non-interactive `claude -p` run, Claude can use the tools listed there without a permission prompt:

```bash
claude -p "Run the test suite and fix any failures" \
  --allowedTools "Bash,Read,Edit,Write"
```

`Bash` lets Claude run most shell commands without asking, though a classifier model can review them first in auto mode and plan mode. `Read`, `Edit`, and `Write` cover reading, editing, and creating files, with exceptions that include writes to protected paths and reads from network paths.

Nadia should not read the list as the full set of tools Claude may call. Calls to unlisted tools still run if they don't need approval.